**Why is `content` not a string? And which fields should I map?**

*I expected plain text per message from the Compliance API and got an array. While I'm fixing it, a field rundown would help.*

`content` is an array of typed blocks, such as `{"type": "text", "text": "..."}`. In Anthropic's example Get chat messages response (Claude Enterprise), the fields are:

- **Message:** `id` (like `claude_chat_msg_01VnBPkLmtj7YdW5QrXKEA8c`), `role`, `created_at`, `content`.
- **`files` entry:** `id`, `filename`, `mime_type`, `size_bytes`, `md5`, `created_at`.
- **`generated_files` entry:** the same, without `created_at`.
- **`artifacts` entry:** `id`, `version_id`, `title`, `artifact_type`.

Check each block's `type`, since work done in a session in the cloud appears as `tool_use` and `tool_result` blocks. The three file and artifact arrays can each be `null`.